**Q: What's the simplest request that shows which of our users cost the most, and what access do I need?**

Your organization must be on a Claude Enterprise plan, and your API key needs the `read:analytics` scope. The legacy Get Per-User Cost endpoint returns cost per user ranked by spend. Send the key as a bearer token and supply `starting_at`, the inclusive start of the range:

```bash
curl -G https://api.anthropic.com/v1/organizations/analytics/user_cost_report \
    -H 'anthropic-version: 2026-10-21' \
    -H "Authorization: Bearer $ANTHROPIC_API_KEY" \
    -d 'starting_at=2026-09-01T00:00:00Z'
```

Only cost attributed to a user account appears in the results. For new integrations, use `GET /v1/organizations/analytics/cost` in the Usage and Cost Analytics API instead.